`task_budget` is the key inside `output_config` that sets a task budget, a beta feature of the Claude API, in the Anthropic Ruby SDK. Its hash has a `type`, here the symbol `:tokens`, and a `total`, here `64_000`. The request goes through `client.beta.messages.create` with the beta `task-budgets-2026-03-13`. In this Claude Opus 5.6 example, `tools` and `messages` are arrays defined earlier.

```ruby
response = client.beta.messages.create(
  model: :"claude-opus-5-6",
  max_tokens: 16000,
  output_config: { task_budget: { type: :tokens, total: 64_000 } },
  tools: tools,
  messages: messages,
  betas: ["task-budgets-2026-03-13"]
)
```